An application that wants the same citable-content delivery method to work in both the Claude Messages API and Managed Agents should return that content from a tool, because a tool result is the only location both products accept. Writing the content directly into a user message is an extra option that only the Messages API offers. The content in question is carried in `search_result` blocks, which let Claude attribute answers to a developer's documents.